Omar, a product manager, has a wish list for his Linear agent before it has answered a single issue. He wonders when the extra features come in and which files they touch.

The `CLAUDE.md` file of the Linear × Claude Managed Agents quickstart in anthropics/claude-quickstarts sets the order. It tells Claude to offer extensions after the base bridge works, and to ask the user which ones, if any, they want. Six are listed: mounting a GitHub repo, MCP tools, outcomes, multiagent, a memory store, and custom tools. Changes to the agent's definition go in `agents/linear-assistant.md`, and changes on the session side go in `src/agent.ts`. An extension may need one file or both. Omar's first milestone is therefore a working reply on a Linear issue, and he chooses extensions after that.